An API that takes its key in a form field will see a meaningless string if the Claude Managed Agents credential behind the call is header-only. The sandbox put its opaque placeholder, the stand-in for the vaulted secret, into the body, and the platform sent it on unchanged, with no real value swapped in and nothing removed. The resulting failure is the service's own authentication error. Any location that is switched off in the `injection_location` of an `environment_variable` credential passes the placeholder through in this way.